**What is the end product of the MCP Agents Interest Group? I keep assuming it ends with an Agents Extension.**

An Agents Extension is only one of three possible outcomes. The planned output of the Agents Interest Group in the Model Context Protocol (MCP) community is a published evaluation of whether an Agents Extension is needed to complement Tasks. Documented use cases and relevant prototype evidence support that evaluation. Based on it, the group recommends evolving Tasks, recommends an Agents Extension, or documents how existing MCP primitives are sufficient. Any agent protocol surface that gets proposed goes through prototypes and implementation feedback before being advanced.